Readers of a gardening advice app watch each answer appear line by line. Its developer plans to wipe the screen whenever a second model steps in, fearing the two halves won't match.

Wiping is unnecessary with server-side fallback, a beta feature (header `server-side-fallback-2026-07-01`) on the Claude API and Claude Models on Google Cloud (Anthropic managed) that retries a refused request on another model within the same call. When the handover comes partway through a stream, the fallback model continues from the text already streamed, so that text stays visible.

One ending calls for removal. If the `message_delta` event carries the stop reason `refusal`, no model answered, and the app should discard everything it displayed for that reply.